Write access to contents and write access to pull requests, expressed as `permissions: {contents: write, pull-requests: write}`, is the full permission set for a GitHub workflow that refreshes a plugin marketplace's pinned SHAs with the community repository's action. The default token is the only credential involved, because the `github-token` input falls back to `${{ github.token }}`, and there is no app install step. The action in question is `bump-plugin-shas`, from anthropics/claude-plugins-community.